The wait rule for open runs in Claude Managed Agents (beta) applies when someone needs the dynamic workflow, the agent's written plan, before the run has ended. By default, let the run end and then ask the agent for the workflow. Three exceptions cancel the wait: the run is paused, its state is unclear, or it could run for hours. In those cases the change goes ahead without the workflow, described as an inference from the run's events and threads.